**Q: I got a `compaction` block back from Claude. Do I paste the summary text into my next prompt?**

Don't extract the text. With on-demand compaction (a Claude API beta), you replace the messages you sent with the assistant message that came back. The `compaction` block stays exactly as the API returned it, `signature` included. Every later request carries exactly one such block and the `compact-2026-09-04` beta header.

In the Python SDK, where `summary` is the compaction response:

```python
history = [{"role": "assistant", "content": summary.content}]
history.append({"role": "user", "content": "Now do the same for Ingredient."})
response = client.beta.messages.create(
    model="claude-opus-5-6",
    max_tokens=2048,
    betas=["compact-2026-09-04"],
    messages=history,
)
```